What would an agent session's work cost at public list rates? Claude Managed Agents (beta) keeps that running total on the session object and expresses it in whole cents, written as a string and paired with a currency code. A session that has accumulated one dollar and eighty-seven cents of consumption reports `{"amount": "187", "currency": "USD"}`. Reading that amount as dollars would overstate the cost a hundredfold. The field that carries this object is `list_cost`, a member of the session's `usage`.